**A 400 error on a valid `display` value**

A Claude API request can fail with 400 `invalid_request_error` even though its thinking `display` value is spelled correctly. For `display: "updates"`, that is the result of omitting the `thinking-display-updates-2026-08-18` beta, and the error is identical to the one an unknown value produces. Once the beta is sent to a supported model like Claude Sonnet 5.5, non-empty `thinking` blocks are all progress updates, the notes Claude writes between tool calls.